In the same terminal where he saved bucket settings as an admin, a developer at a retail-analytics vendor is about to register his first client. The shell still holds the admin token that he exported earlier, and he plans to keep using it.

That credential should be put away first. He is setting up Enterprise Frontier Safeguards (EFS), the beta feature that keeps retained prompts and responses in a platform's own bucket, on Claude Models on Google Cloud (Google managed). Admin sign-in through the `ant` CLI served the storage setup, which calls the Admin API. Before onboarding the first end customer (a client to whom the platform serves Claude), he clears the token:

```bash
unset ANTHROPIC_AUTH_TOKEN
```

He also leaves the `ant` admin profile. Then he has two choices for the onboarding calls: sign in with the CLI to his default workspace, or use another credential for onboarding calls.